Subtracting two timestamps solved the mystery for a radio station's playlist-blurb writer on Azure Kubernetes Service (AKS). In its decoded Microsoft Entra token, `exp` minus `iat` came to well over 7,500 seconds, and Anthropic was answering `401` `Authentication failed`.

With Workload Identity Federation, the federation issuer's `max_jwt_lifetime_seconds` caps the accepted Entra token lifetime. The Claude Console's **Connect workload** wizard sets it to `7500`, enough for the default 60- to 90-minute `client_credentials` token. A tenant token-lifetime policy or Continuous Access Evaluation (CAE) can extend tokens beyond that.

The fix is to edit the issuer on the **Issuers** tab of the Workload identity page and raise `max_jwt_lifetime_seconds` to match. A tenant that also runs managed identity workloads on VMs, App Service or similar platforms uses `86400`, which covers both paths. A longer accepted lifetime keeps a leaked Entra token exchangeable for longer; if one leaks, disable the federation rule.